`CitationContentBlockLocation` is what a citation looks like in the Claude API C# SDK when the cited material is a custom content document. Its location is expressed in blocks, through `StartBlockIndex` and `EndBlockIndex`, and `CitedText` carries the cited passage. Match it on the `.Value` of a `TextCitation`, the union type held in `TextBlock.Citations`.

```csharp
switch (citation.Value)
{
    case CitationContentBlockLocation b:
        Console.WriteLine($"{b.CitedText} (blocks {b.StartBlockIndex}-{b.EndBlockIndex})");
        break;
}
```